Once a Claude Managed Agents session exists, an update can't change whether its agent continues working during tool calls. That choice is fixed at creation through the `async_tools` field. To create a session with the feature off, leave the field out, which is treated as `{"type": "disabled"}`. Don't send `null` for this purpose, because the API rejects that value with a 400.